When the NCT ID of one particular clinical trial is known and its eligibility criteria, outcomes, study design or contact information are needed, the Clinical Trials MCP connector can retrieve them in a comprehensive record. The Healthcare MCP Tool Reference, a file of the Prior Authorization Review Skill in Anthropic's anthropics/healthcare GitHub repository, gives `trials_details` as the tool for this lookup.